A developer connecting an agent to a warehouse inventory service has the service's secret inside a request body held in a shell variable. Her other scripts send bodies with `<<<"$body"`, and she is about to reuse that habit to store this credential.

With Anthropic's `ant` CLI for the Claude API, this case calls for a different form. A here-string (`<<<`) can put the body in a temp file. When a required field holds a secret, such as `auth` on `beta:vaults:credentials create` (vaults are a beta resource), pipe from `printf` instead. The `...` stands for the command's other flags:

```sh
printf '%s' "$body" | ant beta:vaults:credentials create ...
```

Pipes into `ant` are normally discouraged because it waits at most 10 ms for stdin. Here the secret sits in a required field, so if `ant` misses the body, it stops and sends nothing.